**One Claude update, three audiences**

Anthropic's changelog announcement that interactive connectors can open the whole tool in Claude affects users, admins and developers in different ways. An interactive connector is a connector that shows a tool inside Claude.

**Users** get a larger view and quicker access. The earlier small live view gives way to the full tool, shown in full screen or alongside the chat, provided the connector in question supports this. Users can also skip the prompt and open a connected tool directly, and they can pin their most-used tools to the sidebar and the + menu.

**Admins** have no new restriction method to learn. According to the changelog, "Admins can restrict a connector's tools the same way they do today."

**Developers** are pointed to the layer underneath. Interactive connectors run on MCP Apps, and the announcement said that support for more of that extension had entered public preview for developers. App tools and embedded sites were named among the parts covered by the preview.

The difference in status matters when comparing these groups. The user-facing update was described as rolling out on the web and in the Claude desktop app on all plans, visible once an account has the new Claude that brings chat and Cowork together, while the broader MCP Apps support for developers was described as a public preview.